**Can't I remake our cross-organization key where we made the first one?**

**Q:** Our long-running admin key came from claude.ai and still works across every organization under our parent. So a new key from claude.ai will have the same reach, right?

**A:** It won't. Existing keys from claude.ai or the Claude Console that work across all organizations keep that access, which is why yours still works. A new Enterprise Admin API key created in claude.ai is for your organization only.

To replace the cross-organization key, you have two routes. If your parent organization is enrolled in Centralized Management and includes a Claude Enterprise organization, create the key on the API keys page of admin.claude.com. Without that, create a separate key in each organization.